**The 5-minute minimum on Claude code execution**

A command that finishes within seconds in Claude's sandbox still falls under a 5-minute minimum. That floor applies to Claude API requests that use the code execution tool without a qualifying web tool, which means `web_search_20260209`, `web_fetch_20260209` or a later version of either. Such requests are metered on a measure kept apart from tokens, called execution time.